Before announcing his remote MCP server for a library catalog, Andrei wants proof that sign-in works with Claude itself. So far he has only run his own scripts against the OAuth endpoints, and those scripts behave however he wrote them.

The way to test is to add the server to Claude as a custom connector, which means adding it by URL, and then exercise the auth flow. That puts Claude's real OAuth client against his server, and the client is stricter than the MCP specification in places. Claude needs a `401` to start sign-in, uses only the first entry in `authorization_servers`, and waits up to 10 seconds for discovery, registration, and token endpoints. In the hosted Claude apps, the redirect URI to register is `https://claude.ai/api/mcp/auth_callback`. Errors that he may need to diagnose include "Couldn't reach the MCP server" and "Authorization with the MCP server failed".